The "Basic Flow" in the Zoom plugin's "Create a Zoom Doc" example has two steps. Step 1 gathers the content that the document will hold, and Step 2 creates the Zoom Doc with `create_file_with_content`. When that content comes from a meeting, the zoom-mcp skill says to use the current Zoom MCP retrieval tools first, namely `search_meetings` and `get_meeting_assets`. The plugin is partner-built and sits in Anthropic's knowledge-work-plugins repository.

```text
search_meetings
get_meeting_assets
create_file_with_content
```